**Say I've booked a work trip with Otto Travel and I can't remember where the hotel is or what my confirmation number was. Can I get that from Claude?**

Yes. The Otto Travel plugin for Claude offers what its marketplace listing calls "Trip details on demand". The listing gives three examples of those details: flight times, hotel addresses and confirmation numbers. Both things you've forgotten are on that list, and so is the time of your flight if you need to check it. Looking up details sits alongside the plugin's other described jobs of searching, comparing, booking and changing business travel. Its tool list includes `get_bookings` and `get_booking_detail`.